In a Claude Team or Enterprise organization that reviews skills before publication, the reviewer has the final word on rollout. That person, an owner or someone permitted to review requests, picks the audience, either everyone or specific groups. The reviewer can also override the offering mode the creator proposed: Required, Installed by default, or Available to install. Release notes for the reviewer are optional. A creator starts this process in Customize > Skills by opening the skill and clicking "Publish to org."